A developer at a weather data startup keeps assorted certificates in his working folder, including a `ca.crt` for an unrelated service. He is about to repair the team's Helm install of a Claude Enterprise MCP tunnel by switching it to a certificate authority (CA) that setup added.

The Helm check starts by decoding the CA from the `mcp-tunnel` Secret into a local file:

```bash
kubectl -n mcp-tunnel get secret mcp-tunnel -o jsonpath='{.data.ca\.crt}' | base64 -d > ca.crt
```

This command overwrites any `ca.crt` in the current directory, so his unrelated file would be replaced. He should run it from a directory with no `ca.crt` worth keeping and stay there, because the following `openssl verify` command reads the file through `-CAfile ca.crt`. On a research preview tunnel in claude.ai, the repair applies from release 3.0.0 onward.